`enforcement_status` and `enforcement_actions` on a Claude API user profile, the record for one end customer, report the restrictions or bans that Anthropic has open on that profile. A third field, `programs`, holds the customer's status in each Anthropic program that the API reports, the Cyber Verification Program being one example, and plays no part in attribution. Anthropic fills in all three, so a request to `POST /v1/user_profiles` must not include them.